A structured first look at potentially blocking patents, kept deliberately short of a formal freedom-to-operate (FTO) opinion, is the job of fto-triage, a skill in the ip-legal IP Counsel plugin of Anthropic's claude-for-legal repository on GitHub. One outcome is ruled out by its instructions: a statement that the product is clear to launch. Doubtful points get flagged instead, under the rule "If uncertain, flag — patent counsel decides."